While adding live output to a wine-pairing assistant, a Rust developer has this line working:

```rust
let mut stream = client.messages().create_stream(params).await?;
```

Now she also wants the finished recommendation in one piece, and she has found `accumulate()`, the Claude API Rust SDK method that makes a stream build the final message as well as yield events. Her instinct is to add it at the end of the line, after the stream has been awaited.

That position is wrong, because the order of calls matters. `accumulate()` is chained directly onto `client.messages().create_stream(params)`, and `.await?` follows it:

```rust
let mut stream = client.messages().create_stream(params).accumulate().await?;
```

Read from left to right, the line creates the streaming request, turns on accumulation, and only then awaits. With that sequence in place she can loop over `stream.try_next().await?` to show the pairing as it is written, and afterwards call `stream.final_message().await?` for the complete recommendation.